A crossword-app studio is moving its monitoring account from one regional server of its vendor to another, so the hostname that receives Claude's traces must change. An abandoned test target needs removing too.

Both jobs happen on a destination's page in the Claude Console. A destination is the OpenTelemetry endpoint that the Claude API exports spans to. An admin opens it from the OpenTelemetry settings page with the **Workspace** filter on **All**. There the admin can change settings and click **Save**, click **Disable** or **Enable**, or choose **Delete** in the **More actions** menu.

Changing the host of the **OTLP endpoint URL** has two extra requirements. The header values must be entered again, and any **Traces endpoint URL** must get the same new host or be cleared. For the test target, deliveries stop within about a minute after it is disabled or deleted.